The file sample-report-output.md in the GitHub repository anthropics/claude-code-monitoring-guide holds a sample productivity report. It is the saved output of the Claude Code ROI report generation prompt, which has Claude combine a team's sprint velocity from Linear with Claude Code metrics. The prompt's own file, report-generation-prompt.md, links to it under the heading "Sample Output".